**Three data-facing skills in the Dx Winforms plugin, compared**

DevExpress's Dx Winforms plugin for Claude has separate skills for showing data in a grid, drawing it as a chart, and working with the editor controls. They differ in the control family each one describes.

The grid skill, devexpress-winforms-data-grid, is built around GridControl and the views it can use. Seven views are named: GridView, BandedGridView, AdvBandedGridView, CardView, LayoutView, TileView and WinExplorerView. The same skill also takes in the TreeList, the control it names for hierarchical data.

Charts belong to devexpress-winforms-charts, whose subject is the Chart Control, DevExpress.XtraCharts.ChartControl. Its purpose is data visualization in both 2D and 3D. Where the grid skill lists views, the chart skill lays out an element hierarchy of four parts, namely ChartControl, Diagram, Series and SeriesView, and it also covers data binding.

Editors are handled by devexpress-winforms-editors, whose scope is defined by namespace: it covers every editor under DevExpress.XtraEditors. That includes the BaseEdit hierarchy, whose members include TextEdit, ButtonEdit, MemoEdit, ComboBoxEdit, ImageComboBoxEdit, CheckedComboBoxEdit and LookUpEdit.

In short, the grid skill covers one main control with many views plus a tree control, the chart skill covers one control with a layered element structure, and the editors skill covers a whole family of controls sharing a namespace.